**Worked example: two Helm installs, two different cleanups**

Two Claude Enterprise MCP tunnel installs, neither a research preview tunnel, were repaired after setup stored a wrong value. The credential cleanup differed because only one involved a second tunnel.

**Install A: a typo in `tunnel.domain`.** This install always used the correct tunnel's ID and tokens, setup never ran for any other tunnel, and no other tunnel lists its certificate authority (CA). With none of those conditions met, the operator skips both the CA fingerprint comparison and the wrong-tunnel revocation. The setup token check still applies: an Owner looks under **Setup tokens** on the correct tunnel's page in claude.ai and revokes any token obtained for it that isn't already revoked. The operator removes the `tunnel-setup` Secret if one exists. No new connect token was stored, so there is no old connect token Secret to delete.

**Install B: another tunnel's `tunnel.id` and connect token.** Before creating a new connect token Secret, the operator wrote down the name held in `tunnel.connectTokenSecret`. Cleanup opens with the same setup token revocation and `tunnel-setup` deletion. The operator then prints fingerprints for install B and for all of the wrong tunnel's installs, one of them stopped, each under its own install name. None matches B's, so the CA has no reason to stay there.

On the wrong tunnel's page, the Owner revokes the connect token that B used, after confirming that no install there still uses it, and revokes the CA with B's fingerprint. Last, the operator deletes the Secret whose name was written down. The `mcp-tunnel` Secret remains in the cluster.